**I've got sales_data.csv on my laptop. How does a Claude Managed Agents session actually get to read it?**

It takes two steps: upload the file through the Files API (in beta), then mount it when you create the session, which is the running agent instance. In Python, with `env` and `agent` already created:

```python
with open("sales_data.csv", "rb") as f:
    dataset = client.beta.files.upload(file=("sales_data.csv", f, "text/csv"))

session = client.beta.sessions.create(
    environment_id=env.id,
    agent={"type": "agent", "id": agent.id, "version": agent.version},
    resources=[
        {
            "type": "file",
            "file_id": dataset.id,
            "mount_path": "/mnt/session/uploads/sales_data.csv",
        }
    ],
    title="Sales analysis",
)
```

The `resources` entry connects the uploaded file's ID to `mount_path`, an absolute path inside the container. Include that path in the task you send, as the Claude Cookbook data analyst example does.